`spinnerTipsOverride`, the Claude Code setting for custom spinner tips, is read up to a limit of 200 tips. The limit spans both places where tips can be listed: the inline `tips` array and the JSON file named by `tipsFile` (v2.1.247 or later, honored from user, `--settings` and managed settings). An invalid entry does not break your configuration. Claude Code drops that entry, emits a debug warning, and still accepts the settings file.